# How to compare two images with Claude in Python

One Claude API request can hold several `image` content blocks, and Claude Opus 5.6 examines them together. That makes a single call suitable for side-by-side comparisons, questions about what differs, and ordered material such as a document's pages.

**1. Check the format.** Accepted media types are `image/jpeg`, `image/png`, `image/gif` and `image/webp`. Animation is unsupported, so an animated file contributes only its first frame.

**2. Label each image.** Put a brief text block such as `Image 1:` ahead of every image. The label gives you a name to use in the question and in later turns.

**3. Ask the question last.** This Python SDK example sends two base64-encoded PNG images:

```python
import anthropic

image1_data = "iVBORw0KGgoAAAANSUhEUgAAAAEAAAABCAIAAACQd1PeAAAADElEQVR4nGP4z8AAAAMBAQDJ/pLvAAAAAElFTkSuQmCC"
image2_data = "iVBORw0KGgoAAAANSUhEUgAAAAEAAAABCAIAAACQd1PeAAAADElEQVR4nGNgYPgPAAEDAQAIicLsAAAAAElFTkSuQmCC"

client = anthropic.Anthropic()
message = client.messages.create(
    model="claude-opus-5-6",
    max_tokens=1024,
    messages=[
        {
            "role": "user",
            "content": [
                {"type": "text", "text": "Image 1:"},
                {
                    "type": "image",
                    "source": {
                        "type": "base64",
                        "media_type": "image/png",
                        "data": image1_data,
                    },
                },
                {"type": "text", "text": "Image 2:"},
                {
                    "type": "image",
                    "source": {
                        "type": "base64",
                        "media_type": "image/png",
                        "data": image2_data,
                    },
                },
                {"type": "text", "text": "How are these images different?"},
            ],
        }
    ],
)
print(message)
```

**4. Continue the conversation.** Further images go into a later `user` turn, built with the same label-then-image pattern. Claude Opus 5.6 can still access every image from the preceding turns of the conversation. A new turn holding two more pictures and the question "Are these similar to the first two?" therefore works without copying the first pair into that turn's content.